**`plugins.versions.create` and `plugins.versions.list`**

`client.beta.organization.plugins.versions.create(plugin_id, **params)` creates a version of an organization plugin in the Anthropic Python SDK and returns a `BetaPluginVersion`. `versions.list(plugin_id, **params)` lists a plugin's versions and returns `SyncPageCursor[BetaPluginVersion]`. These beta methods share the path /v1/organizations/plugins/{plugin_id}/versions, with POST for `create` and GET for `list`. The SDK lists no update or delete method for plugin versions.

```python
# client is an SDK client; the dicts hold request parameters
new_version = client.beta.organization.plugins.versions.create(plugin_id, **create_params)
versions = client.beta.organization.plugins.versions.list(plugin_id, **list_params)
```